**A contractor's home laptop can't run this test**

A regional newspaper hired a contractor to hook its photo archive up to Claude Enterprise. The archive's MCP server sits behind an MCP tunnel, and the login page at `https://sso.example.corp/authorize` lives on the newsroom's corporate network. The contractor plans to try the login from home, assuming that the tunnel carries everything.

An OAuth sign-in has two callers. Claude calls the metadata, the token endpoint and any dynamic client registration endpoint, and those can be on a tunnel hostname. The member's browser calls the authorization endpoint itself, so that endpoint must be public or on a corporate network that the device is on. A tunnel hostname can't stand in, because it accepts connections only from Claude. The contractor therefore needs a device on the newsroom network, and connects the connector in claude.ai from there.